**One line changes, and so does the limit that applies**

Headroom measured while running Claude Fable 5.1 describes the rate limit that Claude Fable 5.1 shares with Claude Fable 5. It doesn't describe the newer model's limit. Once requests name `claude-fable-5-2` instead of `claude-fable-5-1`, they fall under a rate limit that belongs to Claude Fable 5.2 alone. For that reason, checking rate limits comes before moving production traffic in a migration to Claude Fable 5.2.